A team automating data entry in supplier portals has Claude drive a browser. After one action, a developer wants to attach a downloaded invoice to the action's reply as a document, the way the team's custom tools already do.

That is not permitted for these calls. On the Claude API, an ordinary `tool_result` can hold `text`, `image`, `document` or `search_result` blocks, but results for members of the computer use and browser use toolsets (individual actions such as `screenshot` or `navigate`) are narrower. A member result is limited to `text` and `image` blocks. Browser use has one addition: its result may also include a single `browser_state` block. The browser members that manage tabs are a special case, returning that `browser_state` block and nothing else. The invoice cannot go in as a `document` block on a member result.